**Q: My plugin appears in the init message's `plugins` list, so it loaded fine, right? Its hooks don't seem to do anything. (TypeScript Agent SDK)**

Being listed in `plugins` doesn't prove that every part loaded. Check `plugin_errors` on the same `SDKSystemMessage`. That array lists plugin load failures of two kinds: a plugin that didn't load and is missing from `plugins`, and a plugin that loaded without one of its parts, such as its hooks file.

```typescript
if (message.type === "system" && message.subtype === "init") {
  for (const err of message.plugin_errors ?? []) {
    console.warn(err.plugin, err.message);
  }
}
```

When nothing failed, the key is omitted altogether. `SDKSystemMessage` declares `plugin_errors` in Agent SDK v0.3.283 or later.